Sampling parameters (`temperature`, `top_p`, `top_k`) and the thinking budget field `budget_tokens` share a fate on a group of Claude models: the Claude API returns a 400 for either. The group is Claude Opus 4.7, Opus 4.8, Opus 5, Opus 5.5 and Opus 5.6, Claude Sonnet 5.6, and Claude Fable 5, 5.1 and 5.2. The two fixes differ. Sampling parameters are deleted from the request, while a budget is replaced by adaptive thinking:

```json
{"thinking": {"type": "adaptive"}}
```